**If the Infrastructure WG handles CI and publishing for MCP, does that mean they control SDK releases now?**

They don't. For the SDK Working Group and SDK maintainers, the Model Context Protocol (MCP) Infrastructure Working Group supplies shared tools for repository setup, access, CI and publishing. Responsibility for each SDK and its releases remains with the SDK maintainers. The arrangement with other Working Groups (WGs) and Interest Groups (IGs) follows the same pattern: the Infrastructure WG offers tools for group setup, membership, communication and infrastructure, and every group stays responsible for its own work and its own services.